Rerunning the job didn't help. A moving company's scheduler kept resubmitting an agent task that asked for a rate sheet in `.xlsx`, while the attached checklist said that the deliverable must be a PDF and not a spreadsheet.

In Claude Managed Agents (beta), that task is an outcome: a `user.define_outcome` event with a `description` of the work and a `rubric` that a separate grader scores against. When `span.outcome_evaluation_end` carries `result: "failed"`, the rubric fundamentally doesn't match the task, for example because `description` and `rubric` contradict each other. The session goes `idle` afterward.

This differs from `needs_revision`, where the agent starts another iteration. After `failed`, the developer should read `explanation`, compare the two fields and fix the mismatch. Because `failed` is terminal, a corrected `user.define_outcome` can then be sent in the same session.